Anthropic's grow-pipeline skill, in the small-business plugin, relies on connectors, which are links to outside tools such as Apollo, HubSpot and a mail service. When one of these fails during a run, the skill tells Claude to say which connector failed and then ask the business owner how to proceed. The owner is offered three choices: retry, fall back to files, or stop.